**"Guessing at cost" for an eval of a Claude application**

"Guessing at cost" is the failure mode of quoting an eval's price from assumed token counts. Such guesses are routinely off by 3-10×. When someone asks what an eval of a Claude application will cost, the answer must rest on at least one measured run, with real `usage` figures taking the place of assumptions.